**I thought strict checking of edited history on all accounts was a Fable and Mythos thing. Are Claude Opus 5.6 and Claude Sonnet 5.6 more lenient?**

They aren't. Claude Opus 5.6 and Claude Sonnet 5.6 enforce the preserved-thinking prefix check on every account, just as Claude Fable 5.2 and Claude Mythos 5.2 do. That check has the Claude API confirm that the conversation before a replayed `thinking` block is unchanged since the block was produced. The behavior on Opus 5.6 and Sonnet 5.6 has not yet been observed directly, but no account is exempt under the stated rule. Plan for it if your harness edits earlier turns.